**Q: We want customers to cover the cost of the Claude calls our app makes. Is the Claude sign-in approval screen how they consent to that?**

It isn't. With Sign in with Claude (in beta), the approval covers identity details: an account identifier and, if you request them, an email address and name. A user who approves that sign-in has not allowed your app to use Claude on their behalf, and has not allowed you to bill them. The feature you want is Linked billing, which is separate from sign-in and lets customers pay for the Claude usage in your product. Use Sign in with Claude to learn who the user is, and Linked billing for who pays.